**Smallest possible diff to add prompt caching to an existing `messages.create` call in TypeScript?**

One line. With the Claude API's automatic caching, you add `cache_control` at the top level of the request and leave the rest alone:

```typescript
const response = await client.messages.create({
  model: "claude-opus-5-6",
  max_tokens: 16000,
  cache_control: { type: "ephemeral" }, // the added line
  system: "You are an expert on this large document...",
  messages: [{ role: "user", content: "Summarize the key points" }],
});
```

Notice that `system` is still a plain string. The setting sits on the request itself, so the system prompt needs no conversion into an array of text blocks. This pattern in `@anthropic-ai/sdk` caches the last cacheable block in the request automatically, and it is the recommended way to use prompt caching.